**`--message` with a PDF file reference**

The `--message` flag of `ant messages create` takes a structured value, and that value can include a file reference (a quoted path starting with `@`). This is how the `ant` CLI sends a PDF to Claude's Messages API:

```bash
ant messages create \
  --model claude-opus-5-6 \
  --max-tokens 1024 \
  --message '{role: user, content: [
    {type: document, source: {type: base64, media_type: application/pdf, data: "@./scan.pdf"}},
    {type: text, text: "Extract the text from this scanned document."}
  ]}'
```

The CLI places the contents of `scan.pdf` in the `data` field of the `document` block.